Nothing in a dependency-upgrade assistant's job calls for browsing the internet. It should have GitHub's tools and the standard built-in ones, minus web access, and its PHP developer wonders whether that takes two agents.

One agent is enough in Claude Managed Agents (beta): the `tools` array can hold the agent toolset and an MCP toolset together. With the Claude PHP SDK 1.0.0 or later, and all classes imported from `Anthropic\Beta\Agents`:

```php
$tools = [
    BetaManagedAgentsAgentToolset20260401Params::with(
        defaultConfig: BetaManagedAgentsAgentToolsetDefaultConfigParams::with(
            permissionPolicy: BetaManagedAgentsAutoPolicy::with(),
        ),
        configs: [
            BetaManagedAgentsWebFetchToolConfigParams::with(enabled: false),
            BetaManagedAgentsWebSearchToolConfigParams::with(enabled: false),
        ],
    ),
    BetaManagedAgentsMCPToolsetParams::with(mcpServerName: 'github'),
];
```

Pass this as `tools:` to `$client->beta->agents->create()`, with a server named `github` declared in `mcpServers`. `defaultConfig` sets the auto permission policy, under which a call can pause for approval, so the app's event loop must answer it. `configs` turns off web fetch and web search; set `enabled` to true only when the job needs the web.